An undergraduate, Darius Guzman, is working on a summer project about marine bacteria and uses Claude on the Free plan. He assumes a research database plugin will require a paid subscription and is ready to give up on the idea.

He doesn't need to upgrade to try mgdb, the Claude plugin that gives read-only access to proteins from public genomes and metagenomes. Users sign in with a Claude account, and the accepted plans are Free, Pro, Max, Ultra, Team and Enterprise. Two conditions shape what Darius should expect. mgdb is in beta, and hourly limits apply, so he plans his protein lookups knowing that he can only run so many within an hour.